**Where should I put my offer template and comp approval so Claude Cowork uses our real numbers? Also, where do the finished files end up?**

Put everything in one working folder on your machine: the candidate summary, your offer letter template, the comp approval, and the benefits one-pager. Then give Claude access to that folder in the Claude desktop app. A folder such as `Hiring / Senior-PM-Growth / offers` might hold:

```
offer-letter-template.docx
candidate-summary-ARivera.pdf
comp-approval.xlsx
benefits-overview-2026.pdf
```

Claude reads from the folder, which is why the filled offer and the deck quote your real terms. It writes its output back to that same folder, so the filled offer, the email draft, and the HTML deck land next to the files they were built from.